**Q: My database stores box positions normalized to a fixed range. Can I just tell Claude to answer in that format?**

Ask Claude for absolute pixel coordinates instead and convert afterwards. Claude does poorly with normalized coordinates such as a 0 to 1000 scale, so state the unit in the prompt, for example: "Give the bounding box of the logo in absolute pixel coordinates."

The returned pixels refer to the image Claude processed, meaning your image after any resize, with the origin at the top left. Normalize against those resized dimensions, not against the padded size Claude uses internally. In Python:

```python
x_norm = x / resized_width * 1000
y_norm = y / resized_height * 1000
```

If the image was within the model's limits and wasn't resized, the resized width and height are simply the originals.